A developer who comes across a file called `SKILL.md` in a Claude Platform project is looking at part of a folder-based unit. The file isn't free-form, since its format is defined, and the unit it belongs to is structured as a folder. That unit is an Agent Skill, from Anthropic's Agent Skills feature.